Rehearsals for a community theater happen through a web page that a volunteer built around Zoom, and something goes wrong without enough detail to show where. He wants the browser code to report more about what it is doing. The answer is verbose logging, which the "SDK Logs & Troubleshooting" reference of the Zoom plugin, in Anthropic's knowledge-work-plugins repository, shows how to switch on. The call depends on the SDK in use. In the Zoom Web SDK, the log level is set on `ZoomMtg`; for the Video SDK on the web, a `debug` option is passed when the client is initialized.

```javascript
// Enable verbose logging
ZoomMtg.setLogLevel('verbose');

// Or for Video SDK
client.init('en-US', 'CDN', { debug: true });
```

According to the reference, SDK logs serve both for diagnosis during development and for Zoom support escalations.